`user.interrupt`, sent without a `session_thread_id`, is a session-wide stop in a Claude Managed Agents multiagent session (beta). It interrupts every thread that has not been archived, which covers the subagent threads and the primary thread alike. Leaving the field out does not aim the event at the primary thread alone. With dynamic workflows on, open runs and their threads follow separate interrupt rules.

```python
client.beta.sessions.events.send(session.id, events=[{"type": "user.interrupt"}])
```

The call above uses the Python SDK.